**A blocked build does not hold up the builds after it**

Later builds can still be uploaded while an earlier one is blocked by its content scan in a Plugins API release pipeline. The plugin is pinned, so members stay on the served version, and whatever you upload goes in as the next build. Promoting one of those later builds ends the need to watch the blocked one. Until then, recheck it in a later run without uploading: take its saved version ID and begin at the step **Check the new version's scan**.